Every morning Aisha opens her code editor, starts Claude Code in a terminal, and then takes a separate step to link the two. It is a small chore, but she repeats it many times a day as she moves between client projects.

She can fold that step into the launch command with the Claude Code CLI flag `--ide`:

```bash
claude --ide
```

At startup, Claude Code then connects to her IDE (integrated development environment) on its own. One condition governs this: exactly one valid IDE has to be available. If none is available, or if there are two or more valid candidates, the condition is not met. For Aisha, who normally works in one editor at a time, the flag fits her routine.